**Which categories search for asana, github, slack or google docs**

The keywords asana, jira, linear, monday and tasks are the search terms for the `project-management` category. A search with github, gitlab, bitbucket and code covers `software-coding`. For `chat` the terms are slack, teams and discord, while google docs, notion and confluence belong to `documents`. These lists are passed to `search_mcp_registry`, a tool for finding connectors in the MCP directory, and they come from the category-to-keywords mapping of the cowork-plugin-customizer skill in Anthropic's cowork-plugin-management plugin.